A small agency automates data entry into an old desktop inventory program by letting Claude operate the screen. Its integration declares the `computer_20251124` tool and ran on Claude Fable 5.1. Once the developer changes the model to `claude-fable-5-2` on the Claude API, requests are rejected with a 400 error.

The tool version is the cause. With Claude Fable 5.2 and Claude Mythos 5.2 (`claude-mythos-5-2`), the earlier computer use tool `computer_20251124` returns a 400 error everywhere except Amazon Bedrock. This is among the four changes from Claude Fable 5.1 that can break existing code.

The fix is to move the integration to the computer use toolset, which takes the place of the earlier tool on these models. Because Amazon Bedrock is the lone exception, a test that passes there says nothing about whether the same request works on the Claude API.